# Replying to a department that disputes its Claude charge

The reply below was drafted by an administrator whose Claude Enterprise organization bills departments from Usage and Cost Analytics API reports grouped by claude.ai project and project tag (beta; access to project tags is required). A project tag is a label on a project, here `cost_code` with the value `CC-4410`.

Hello Priya,

You raised four points about the November statement.

*"Some of this work wasn't ours."* That is possible. Whoever does the work picks the project it goes into, and people set the tags on each project. Claude doesn't confirm that the work belongs to the project or the code, so the report reflects those choices. Please check who has been working in your projects.

*"Contract review is listed twice."* A project that was upgraded to the new projects experience can show up under two IDs, which gives it two rows. If Contract review was upgraded, both lines describe that one project.

*"Our Research runs look cheaper than expected."* The report places part of the cost of every claude.ai Research run under no project, so that portion isn't on your project's line. The no-project row holds other cost as well, such as most usage from before reporting by project was available to us.

*"The figure differs from the one you sent earlier."* A past month's total for a project or tag value can move after the month ends, even when the rows added up at the time. There is no set date on which it becomes final. We save each month's report and request the month again later, so I can show you which rows changed between the two copies.

Regards,
Sam